**Q: I'm new to Zoom RTMS. When a message shows up from the server, how can I tell whether it holds audio, video or transcript text?**

Look at its message type. The `RTMS_MESSAGE_TYPE` enum gives each kind of media its own value, and the RTMS reference in the partner-built Zoom plugin for Claude lists five of them:

- 14 `MEDIA_DATA_AUDIO` carries audio data.
- 15 `MEDIA_DATA_VIDEO` carries video data.
- 16 `MEDIA_DATA_SHARE` carries screen share data.
- 17 `MEDIA_DATA_TRANSCRIPT` carries transcript data.
- 18 `MEDIA_DATA_CHAT` carries chat data.

All five travel from server to client. Screen share arrives under its own type, 16, separate from video at 15, and transcript and chat are likewise split between 17 and 18.